**How do I tell which subscription an incoming MCP notification belongs to? Does the server generate some token I need to store?**

There's no new value to learn, because the ID comes from your own request. In Model Context Protocol (MCP) version 2026-07-28, every notification on a subscription stream carries `io.modelcontextprotocol/subscriptionId` in its `_meta`. The value is the JSON-RPC `id` of the `subscriptions/listen` request that opened the stream.

If your client sent that request with `"id": 4`, the notifications on the stream include:

```json
"_meta": {
  "io.modelcontextprotocol/subscriptionId": 4
}
```

Remember the `id` when you send the listen request, then match it against this field. That correlates each notification, starting with the acknowledgment, with the subscription that produced it.